Code that pulls one `X-Webhook-Signature` value from the request and computes its own HMAC targets a format that Claude Managed Agents webhooks do not use. Replace the hand-rolled check with the Python SDK's beta method and hand over the whole, unmodified set of headers, where `raw_body` is the body as received:

```python
event = client.beta.webhooks.unwrap(raw_body, headers=dict(request.headers))
```

What Anthropic actually attaches to each signed delivery is a set of three headers, named `webhook-id`, `webhook-timestamp` and `webhook-signature`.